**Q: I'd assumed a fast-growing place like Montgomery County, Texas wouldn't have much hunger. Isn't the food bank there serving a fairly small need?**

No. The Claude case study on Montgomery County Food Bank does describe the county as the fourth-fastest-growing in the United States, but it also reports that about one in six residents and one in four children experience food insecurity. Master-planned communities in the county sit beside rural food deserts. During a government shutdown, the food bank served its neighbors more than 115,000 times in a single month. Across the county, roughly 120,000 people face food insecurity.